An IT lead at a law firm is asked how a lawyer keeps watch over a long research run in Claude and how approval requests or a stop get handled. She looks at the Clio plugin's tool list, which includes five tools for live conversations and approvals:

```
get_live_conversation
get_live_conversation_event
respond_to_interruption
list_approval_keys
stop_conversation
```

The plugin's description explains the behavior around them. Vincent, Clio's legal AI agent, plans and carries out its own research while Claude shows its progress, and Claude asks the user before Vincent takes any step that needs approval. Vincent likewise asks before it creates or changes a record in Clio Manage, and Claude puts that request to the user.